`PermissionRequest` and `PreToolUse` hooks that printed an invalid answer became visible in agent view with Claude Code v2.1.248. Agent view, opened with `claude agents` and in research preview, gives each background session a row with its status. When a session was waiting on a permission decision while one of those hooks had printed an invalid answer, the row named the hook event and the schema error. Until that release, the row showed only the pending request.